Enterprise Frontier Safeguards (EFS) is set up in only one of two customer-traffic organizations when the company offering it on Claude Platform also handles protected health information (PHI). The current organization goes on carrying requests that include PHI and doesn't get EFS. A second organization carries the PHI-free traffic. That second organization is where the company, once it has accepted the terms, sets up EFS and onboards its customers.